**EndConversation availability in the Claude Code CLI**

EndConversation, the tool that lets Claude end a session, appears in the Claude Code CLI only when its conditions are all met. The session's model must be Claude Opus 4.8, Claude Sonnet 5, Claude Fable 5, or a later version of one of those families. The session must be an interactive terminal session, which includes a `claude` session in an IDE's integrated terminal, the way the JetBrains plugin runs it. It must not be a `--bare` session, which loads only shell and file tools. Some providers, such as Amazon Bedrock, also exclude the tool.